Months ago, a colleague at a real-estate listings company switched on a sandboxing option in the team's Google Kubernetes Engine (GKE) cluster and never used it. Now the team wants agents there to tidy listing data, using a new install of the latest release of self-hosted Claude Managed Agents.

That option is the Agent Sandbox add-on, and its setup has an order. First, if possible, upgrade the cluster to 1.36.3-gke.1767000 or later. Next, turn the add-on on:

```bash
gcloud beta container clusters update <cluster> --enable-agent-sandbox
```

This team's add-on was already on, so it must check whether a migration is needed. Having no sandboxes doesn't remove that check.

If the cluster has to remain on a version earlier than 1.36.3-gke.1767000, hold automatic upgrades. After installing, migrate the sandboxes before the hold ends.